Disk usage on a build server kept creeping upward, and Kwame, the infrastructure engineer on call, suspected leftovers from finished Claude Code sessions. The server hosts a self-hosted runner. His workaround was a weekly walk through the directories, guessing which files belonged to sessions that were long over.

The runner's log can now narrow the search. With Claude Code 2.1.359, released January 5, 2027, the self-hosted runner gained a log warning that names a session's files that the runner meant to delete but that may still be on disk. Kwame reads the runner's log for this warning and gets the names of the files in question. The wording is "may still be on disk," so a named file is not certain to be present. He checks each one on the server and clears whatever remains.